**Q: How do I tell from the API whether we have Cowork? I read `cowork_enabled` and stopped there.**

Read one more field. In the Compliance API's effective organization settings (`GET /v1/compliance/organizations/{organization_id}/settings`), `cowork_enabled` reports only whether members can use Cowork as a separate product. Admins see it as "Enable for your organization", for Cowork.

Unified Chat and Cowork has its own Boolean, `chat_cowork_unified_enabled`, which matches the admin setting "Chat and Cowork unified". You need both values to describe the organization's Cowork setup. A related field, `efficient_mode_enabled`, reports whether efficient mode is on, and it concerns unified Chat and Cowork.